**Memo to finance: expected Claude API spend for a sublease review**

We were asked what 1,000 sublease summaries would cost if each agreement runs to 300,000 characters. Anthropic's published estimate for exactly that workload is below. Tokens are the units in which the Claude API bills input and output.

| | Claude Opus 5.5 | Claude Haiku 5.5 |
| --- | --- | --- |
| Input tokens per agreement | 108,000 | 108,000 |
| Output tokens per summary, thinking included | 6,200 | 3,100 |
| Input cost | $432.00 USD | $54.00 USD |
| Total | $556.00 USD | $61.75 USD |

Both models read the same number of tokens, while the Opus 5.5 summaries use twice the output. On either model, reading the agreements accounts for most of the bill. The Haiku 5.5 column uses that model's long-prompt prices, which apply because each prompt exceeds 100,000 tokens.

If we run Claude Opus 5.6, the rates match Opus 5.5: $4.00 USD per million input tokens and $20.00 USD per million output tokens. The $556.00 figure is still only a guide for Opus 5.6, because token counts can differ between the two versions.

Neither total is a quote. Output length changes with the document and even between runs on the same document. Before the budget is approved, engineering proposes four steps:

1. Summarize a few of our own agreements.
2. Multiply the token counts of each response by the chosen model's rates on Anthropic's Pricing page.
3. Average those costs.
4. Scale the average to the number of agreements we hold.